A dashboard at a video game studio shows sign-offs on security controls for the studio's Claude organization. Its parser uses strict enums, and the developer worries that one unfamiliar value or extra key would crash the whole import.

Code that reads Security posture activities from the Compliance API's Activity Feed is meant to be tolerant. For `org_security_control_attestation_updated` activities, which record changes to a control's attestation (its saved value), three rules apply. Pass through any undocumented value of `control`, `action`, or another field. Ignore unexpected fields. Treat a missing key and a `null` value alike.

In Python, `dict.get` on the parsed activity handles all three:

```python
FIELDS = ["control", "action", "status", "previous_status", "review_date"]

def to_row(activity):
    return {name: activity.get(name) for name in FIELDS}
```

Unknown values are copied unchanged, extra keys are skipped, and both absent and `null` fields become `None`.